**Which response block holds the advisor's guidance? (Go SDK)**

*Also, does the main model get the advisor's reasoning or just the conclusion?*

Look for an `advisor_tool_result` block. Claude's advisor tool (beta) uses that block to return guidance to the executor, the model doing the task, and the block also shows up in the response's `content`. The Go and C# SDKs spell that field `Content`.

Only the advice text reaches the executor. The advisor's thinking is not passed along. After receiving the block, the executor keeps generating, informed by the advice. Whether your application can read the block's advice depends on the advisor model: `claude-opus-5-6` returns it encrypted, while `claude-opus-4-8` returns advice you can read.